**How does a consulted model know the problem if nobody asked it anything?**

It reads the transcript. In Claude's two-model setup, the working model never phrases a query for the more intelligent one. All it contributes is a signal that now is the time, sent as a `server_tool_use` block whose `input` is empty. The server then hands over the working model's transcript as quoted context. This split, with timing from the executor and context from the server, belongs to the advisor tool, a beta feature that the executor calls at its own discretion like any other tool.